**A pairing session: "Where did the results go?"**

Two engineers were watching a Claude Managed Agents (beta) session in which the agent had started a dynamic workflow run over several hundred invoices.

**Priya:** Thread after thread is finishing, but I can't find what any of them returned.

**Tomás:** You won't. No event records a run thread's result to the workflow. The primary stream gets `session.thread_status_terminated`, which says the thread is done and nothing about whether a result came back.

**Priya:** This one is `idle`. Can I count it as finished?

**Tomás:** No, an idle run thread can still continue. Once archived, it reads `terminated`.

**Priya:** Here's a `session.error` on one thread's stream. An MCP server failed. Is the run dead?

**Tomás:** That event doesn't end a run by itself. Model, MCP server and credential failures all show up that way, on the failing thread. The run ends only if the thread fails and the workflow lets that failure end it. Then you'd see `program_error`, which looks the same whether a dependency or the workflow's own code was responsible.

**Priya:** The run just ended, and the "reconcile" phase in `phases` never started.

**Tomás:** A listed phase can go unstarted even in a run that completes, and nothing is sent for it. Phase events tell you which phase is open. For how the run ended, read `workflow_run.status_ended`.

**Priya:** Then I'll wait for `agent.thread_message_received` carrying the run's report.

**Tomás:** Don't wait for that. After `workflow_run.status_ended`, the server hands the agent an ending notice and the agent takes a turn on it, but the notice isn't an event on any stream.